**Q: How do I stop users on our third-party Claude Desktop deployment from switching to the mode that bypasses permissions?**

Set `disableBypassPermissionsMode`. Claude Desktop v1.46388.1 (2026-09-04) added this setting for third-party (3P) deployments. It removes bypass permissions mode, so Claude always follows the permission policy you have configured.

The one setting covers two surfaces of the desktop app: Code sessions and Cowork tasks. Since it arrived in v1.46388.1, confirm that your users' devices run that version or later before you rely on it.